**Kubernetes: tier 3 for hosting a Claude Agent SDK agent**

Kubernetes is the third and final tier in the Claude Cookbook's guide to hosting a Python Claude Agent SDK agent (May 22, 2026). Here the agent container runs on your own cluster. The guide recommends this tier for multi-tenant deployments, for regulated environments and for cases where you want full control. It uses the same agent code, image and HTTP interface as the Docker and Modal tiers that come before it.